**Letting file analysis fetch from an internal host**

Rafael, a supply analyst, downloads reference tables from a company server by hand and uploads them to Chat in Claude Desktop, because commands that analyze his spreadsheets cannot reach that server.

His administrator can open the path with `coworkEgressAllowedHosts`, the managed configuration key that lists reachable hosts. In Claude Desktop v2.42304.0 (2026-10-15), commands in Chat's file-analysis sandbox, governed by `chatAdvancedFileAnalysisEnabled`, became able to reach the hosts on that list. With no list, or an empty one, those commands had no network access.

The administrator adds the company server's host to `coworkEgressAllowedHosts` and confirms that Rafael runs v2.42304.0 or later. One later note concerns the other key: v4.29.0 (2026-10-27) reported that `chatAdvancedFileAnalysisEnabled` has no effect when `desktopHome` is `standard`.